Agentic evals, whose trajectories lengthen over many turns, are especially prone to answers being cut short by harness limits. A truncated answer gets graded as wrong although the harness configuration is at fault, and a reader may assume the model stopped by choice. The test is a comparison: the configured context window and output-token cap on one side, the set's longest prompt and longest plausible correct answer on the other. Claude performs it under the check "Token and context limits won't clip any task" in `references/audit.md`, the audit checklist of Anthropic's eval-audit-and-sweep skill.